The science reference of Anthropic's `k12-lesson-differentiation` skill lists four defaults that apply silently when not specified. Tiers are below / at / above. UDL (Universal Design for Learning) features are CER (claim, evidence, reasoning) sentence supports and a vocabulary glossary in all three student worksheets, not Below only. Scope is the full lesson, meaning all phases plus the exit ticket or CER task. The structure of the OpenSciEd curriculum is applied only if OpenSciEd use is confirmed.